**Q: C#, Claude tool runner with streaming: where do the tools go, and what do I loop over?**

Pass the tools as the second argument to `client.Beta.Messages.ToolRunner`, after the `MessageCreateParams` object. No stream parameter is set at creation. Calling `runner.Streaming()` returns a nested async sequence with one inner stream per API call, so you read it with two `await foreach` loops.

```csharp
var client = new AnthropicClient();
var runner = client.Beta.Messages.ToolRunner(
    new MessageCreateParams
    {
        Model = Model.ClaudeOpus5_6,
        MaxTokens = 1024,
        Messages = [new BetaUserMessageParam { Content = "What is 15 + 27?" }],
    },
    [calculateSumTool]
);

await foreach (var stream in runner.Streaming())
{
    await foreach (var streamEvent in stream)
    {
        Console.WriteLine(streamEvent);
    }
}
```

`calculateSumTool` is a tool you defined earlier, and the runner executes it when Claude Opus 5.6 calls it. The tool runner is in beta.